**Q: I went through the Claude Academy course "Introduction to Model Context Protocol", and we wrote a client and a server. I assume every MCP project means building both halves?**

No. In most real-world Model Context Protocol (MCP) projects, you implement either an MCP client or an MCP server, and not both. The course project is a teaching exception: it has you build the two sides so that you can watch how they work together. For your own work, expect to pick one. The client side is what you write when your application code needs to communicate with an MCP server and access its functionality. The server side is the one that provides that functionality, such as the tools a client lists and calls.